The AthenaHQ plugin for Claude applies an exclusion in Claude-authenticated sessions. Answer text sourced from Claude is left out of returned results, as are the prompt, source and finding records derived from those answers. Other supported engines remain available. AthenaHQ is a platform that measures and improves how brands appear across AI answer engines.